**Worked example: examining a suspiciously short proof with math-olympiad's Pattern 40**

The math-olympiad plugin (anthropics/claude-plugins-official) includes verifier_patterns.md, which tells a verifier to run Pattern 40, "One-line-proof-too-clean", on any proof that feels too short. The steps below follow the file's own example.

*Step 1: extract the lemma.* State the key step in full generality, stripped of the particular objects in the problem. Here the lemma reads "rank depends only on monomial support".

*Step 2: try a 2×2 counterexample.* Two matrices with the same support are enough:

- [[1,1],[1,1]] has rank 1.
- [[1,1],[1,−1]] has rank 2.

Support is identical and rank differs, so the general lemma is false.

*Step 3: check the specific conclusion.* A false lemma does not settle the conclusion. When the general lemma dies but the specific claim survives numerically, Pattern 40 says that hidden structure is present and that the verifier should find it.

*Step 4: rebuild the argument.* In this example the structure was a factorization, sgn(π) = f(S)·g(T), which is why the specific case held. The real proof goes through that factorization rather than through the false lemma.

Shortness can also come from how the problem was read. Pattern 60 of the same file, "Easiest-interpretation trap", is run by asking "under which reading is this a real problem?" If an interpretation reduces a 7-point problem to a one-liner, it is probably the wrong interpretation. The instruction in that case is to solve the hard reading and to mention the easy one only as a remark.